**Q: Experienced Python dev, new to MCP. When a tool gets a bad input, do I need to build some special protocol error object?**

For a case like a missing document, an ordinary exception does the job. Error handling in tools built with the MCP Python SDK integrates with normal Python exceptions, so you raise one as you would in any other function. For example, a tool that looks up `doc_id` in a dictionary named `docs` can start its body with this check:

```python
if doc_id not in docs:
    raise ValueError(f"Doc with id {doc_id} not found")
```

The message includes the ID that was requested. The same two lines suit both a tool that reads documents and one that edits them, placed before the code that touches `docs[doc_id]`.